**Reading `response.content` in the ticket classifier**

`response.content` in the Anthropic Python SDK holds the blocks of a Claude reply, each with a `type`. The Claude Cookbook classifier, which runs on Claude Haiku 5.5, keeps only blocks whose type is `"text"`, because a thinking block may precede the reply. It joins their text, splits on the opening `<category>` tag, takes the last piece, and strips whitespace. No closing tag needs removing, since the request's stop sequence `</category>` has already trimmed it.

```python
text = "".join(b.text for b in response.content if b.type == "text")
return text.split("<category>")[-1].strip()
```